In an insurance company's admin console, a reviewer scrolls through employees' asks for more Claude spending, switches the filter from waiting to rejected, and gets an error. The response is a 400 reading "cursor does not match current query parameters".

The console uses the Spend Limits API, available to Claude Enterprise organizations only. Its list endpoints paginate with a cursor: each response's `next_page` value goes back as the `page` parameter. A cursor is bound to the filters that issued it. Changing `user_ids[]`, `period[]`, `status[]`, or `actor_ids[]` while still passing an old cursor produces exactly this 400.

Here the console changed `status[]` on `GET /v1/organizations/spend_limit_increase_requests` and kept the stored cursor. The developer now discards the cursor whenever a filter changes and starts a new sequence from the first page, holding the query parameters steady while paging.